**My browsing tool takes pictures of pages, and they pile up. Where should those images go so they can be cleaned out later?**

Return each image inside the `tool_result` of the tool that produced it. Server-side context editing on the Claude API can then clear it, and your client never has to strip it.

Context editing is also the way to clear old tool results in general when a conversation uses preserved thinking, which requires the history before a replayed `thinking` block to stay unchanged. Use `clear_tool_uses_20250919`, available under the beta `context-management-2025-06-27`. Doing the same cleanup in your own code is an edit: rewriting a sent tool result is diagnosed as `tool_results_rewritten`, and removing an earlier image as `media_stripped`.